**Q: I'm new to building MCP servers. One of my tools is slow. What happens in Claude Code if it takes ages to answer? Does Claude just sit there until it's done?**

It waits, but only up to a point. When Claude calls a tool on your MCP server, Claude Code holds the call open and waits for the tool to respond. If the tool takes too long to respond, the call times out, and Claude receives an error message instead of the result.

The behavior resembles how people treat a large download: they keep waiting while the progress bar moves and cancel once it has been stuck for several minutes. A slow tool can show Claude Code that it's still moving by sending progress updates, which are short messages that say how far along the work is.